**Q: If I set `DO_NOT_TRACK`, does that change anything in the requests Claude Code sends to Anthropic's API?**

Yes, from version 2.1.359. That Claude Code release (January 5, 2027) changed requests to Anthropic's API to leave out tool run times and other details that exist only for analytics when you opt out. Any one of three variables triggers it:

- `DISABLE_TELEMETRY`
- `DO_NOT_TRACK`
- `CLAUDE_CODE_DISABLE_NONESSENTIAL_TRAFFIC`

Since one is enough, your `DO_NOT_TRACK` setting already removes those analytics-only details, and you don't need to add the other two for this effect. Run `claude --version` to check that your installed version is 2.1.359 or later.